**Q: Official way to call Claude from a shell script?**

Use the `ant` CLI. It is Anthropic's command-line tool for the Claude API, and it is meant for both shell scripting and interactive use at a terminal. Two features matter for scripts: it has typed flags, and it supports response transforms. Releases come from the GitHub repository `github.com/anthropics/anthropic-cli`, so the repository name differs from the command name, which is just `ant`. The latest version is `2.24.0`. With `ant` you are calling the Claude API yourself: your script sends each request and handles each response.